**After we disabled dynamic workflows on self-hosted Claude Managed Agents, a scheduled deployment can't start sessions anymore. The agent's owner swears she already turned workflows off on that agent. What did we miss?**

Check which version of the agent the scheduled deployment uses. While dynamic workflows (beta) are off on the server, no session can start with an agent that still has them, and an earlier version of the agent may still have them. Ask the deployment's creator to switch to the new version.

Before disabling the feature on the server, list your agents, find those with multiagent type `multiagent_20261001`, and have their owners turn workflows off in the agent's workflow settings. Then get every scheduled deployment or client on an earlier version moved to the new one.